**How does our EDR sensor get into the Claude Cowork virtual machine, and what stops some other package from being installed?**

With the endpoint detection and response (EDR) integration (beta, Team and Enterprise plans), Claude Desktop handles this every time the local Cowork virtual machine (VM) starts. It copies your vendor's sensor package into the VM, then verifies the package's signature against the approved key of the vendor you named. When the signature is valid, Claude runs the vendor's install script inside the VM, no more than once per VM start. If the admin hasn't configured the setting, no sensor is installed at all.